A portfolio manager opens a valuation workbook her team built three months ago and cannot tell why the growth rate was set where it was, or where the revenue history came from. The dcf-model skill, part of the model-builder plugin in Anthropic's anthropics/financial-services GitHub repository, has guidance aimed at this gap. The skill directs the building of discounted cash flow (DCF) models in Excel, and it names four documentation best practices. Every assumption should be documented, with the reasoning behind key inputs. Data sources should be cited, so a reader can see where each data point came from. Any non-standard approach should have its methodology explained. Uncertainties should be flagged by highlighting the areas where visibility is limited. A workbook that follows them answers both of the manager's questions in its own documentation.